**Portable file size and a guard against a failed upload session**

A shell script that opens a Google Drive resumable upload needs the file's size, and `stat -c %s` works only with GNU tools. Counting bytes with `wc -c` runs on GNU and BSD/macOS alike:

```bash
SIZE=$(wc -c < demo.mp4 | tr -d ' ')
```

It must also stop when the opening response, stored in `RESP`, lacks a `Location` header, since then the session was not created. In that case the response goes to stderr and no content is sent:

```bash
SESSION_URI=$(printf '%s' "$RESP" | grep -i '^location:' | tr -d '\r' | awk '{print $2}')
if [ -z "$SESSION_URI" ]; then printf '%s\n' "$RESP" >&2; else
  curl -sS -X PUT "${SESSION_URI}" -H "Content-Type: video/mp4" --data-binary "@demo.mp4"
fi
```

Both techniques come from the Drive API v3 example in the google-drive-api skill of Anthropic's claude-tag-plugins.